**Q: Our plugin marketplace is a git repo pinned to a commit, so nothing should have changed. Yet one plugin disappeared after Claude Desktop updated. How?**

The pin didn't prevent a new fetch. In third-party (3P) deployments, Claude Desktop v18.19841.1 (2026-12-01) changed how git entries in `allowedPluginMarketplaces` work. The app began to copy the files behind symbolic links, and the update fetched these marketplaces again, even at a pinned commit.

A plugin is left out when its folder or manifest is a submodule or a link that the app can't copy, so check the missing plugin for that. To fix it, put real files in place of the submodule or link, then update the pin.